**Keeping the button pressed, then letting go**

A developer at a music school is automating a notation program in which one control responds only while the mouse button stays pressed. A single click does not cover that, so he looks for a way to press and release as separate steps.

The `computer` toolset in the Claude Messages API has two tools for this. The first, `left_mouse_down` (input type `ComputerLeftMouseDownInput`), presses and holds the left mouse button at the current cursor position. The second, `left_mouse_up` (input type `ComputerLeftMouseUpInput`), releases the left mouse button.

The press happens wherever the cursor already sits, so the pointer must be over the control beforehand. In his handler, a `ComputerLeftMouseDownToolUseBlock` with `name: "left_mouse_down"` means pushing the button down and leaving it down. A `ComputerLeftMouseUpToolUseBlock` with `name: "left_mouse_up"` means releasing it. Both blocks carry `toolset_name: "computer"`.